A portfolio manager bought the same token several times at different prices. His organization's books in TRES Finance use FIFO, under which the earliest acquired lots are disposed first. For one sale, he wants the cost taken from a later purchase, while every other transaction keeps the usual method. Spec-ID rules, also called specific lot disposal, do this. As the tres-cost-basis skill in the TRES Finance plugin for Claude Code describes them, they let the user specify exactly which acquisition lot to use when disposing of an asset, overriding the default strategy for specific transactions. The rules are viewed with the `costBasisSpecIdRule` query, set with the `setSpecIdRules` mutation and removed with `deleteSpecIdRules`. The skill tells Claude to always confirm before setting them and to suggest a cost basis recalculation afterwards.